**Pausing an agent for human review, in development and in production**

While a reviewer decides on a risky case, a Claude Managed Agents session stays idle server-side until your application sends its response. For a production system, the session should be driven from a durable backend using the webhook pattern. The plain streaming loop shown in the Claude Cookbook's MongoDB Atlas example is a development convenience. The mechanism that holds the session during this durable wait is called `requires_action`.